The `--check` flag changes what `build-report.mjs`, the claude-api skill's full eval report builder, does with a flow. It runs the trace lint alone and skips rendering.

```
build-report.mjs <flow> --check
```

Traces are the conversation records that an eval runner's trace writer emits, and the full viewer's Transcripts tab displays them. Linting them tests whether the trace writer is producing the right format.